**Q: I can join a Zoom Video SDK session on Windows without supplying a password field, as long as I pass a JWT, yes?**

Right, the password field is optional. Joining goes through `joinSession`, which takes a `ZoomVideoSDKSessionContext` structure, and in that structure `sessionPassword` is marked optional. The JWT isn't the only required value, though. According to the Windows API reference in the partner-built Zoom plugin from Anthropic's knowledge-work-plugins repository, three fields are required: `sessionName`, `userName` and `token`, the last being the JWT token. All four are `const zchar_t*` strings:

```cpp
const zchar_t* sessionName;          // Required
const zchar_t* sessionPassword;      // Optional
const zchar_t* userName;             // Required
const zchar_t* token;                // Required: JWT token
```